**Resource prefixes such as `db_` and `storage_`**

`db_query` and `storage_read` are examples of custom tool names that begin with the resource they act on. Claude Managed Agents (beta) recommends this kind of meaningful namespacing whenever your custom tools span multiple services or resources. The prefix tells the tools apart by what they touch, so tool selection stays unambiguous as the library gets bigger.